**Three kinds of delegation in Claude Cowork, compared**

Anthropic's July 16, 2026 guide to using Claude Fable 5 in Claude Cowork, its agentic AI system for knowledge work, defines delegating as handing Claude a decision that the user would normally make. It names three ways to do this, and they differ in which decision changes hands.

| What is delegated | What the user supplies | Anthropic's example prompt |
|---|---|---|
| The approach | The material and the desired outcome | "Here is last quarter's customer feedback. Find out why cancellations rose and what we should change." |
| The procedure | The job, without naming skills or their order | "put together the quarterly review the way we always do it" |
| The timing | The outcome wanted from repeated work | "I want to start every Monday knowing what changed in the pipeline and what needs a decision." |

With the approach, Claude decides how to work through the material. According to Anthropic, Claude Fable 5 reads everything, picks an approach, and checks its conclusion against the feedback before presenting it.

The procedure depends on skills. A skill teaches Claude a procedure that a team uses, such as how it builds a report, formats a deck or runs an analysis. Anthropic says Claude Fable 5 picks the right skills at the right moment, so the user need not list them.

For timing, Claude sets up the schedule itself and turns the request into a recurring task. The second and third kinds can be combined: Claude can save a procedure as a skill and put it on a schedule, working through the tools that the user has already connected.